# Worked Example: Following Up an Anomaly with IronFlock and Claude

This hypothetical walk-through shows how the capabilities that IronFlock lists for its Claude connector could fit together. An engineer suspects that something is wrong with one machine.

**Step 1: Check the prerequisites.** The engineer needs an IronFlock account and an API key, both of which the connector requires. Scoped API keys and the user permissions already set in IronFlock govern access.

**Step 2: Find the machine.** Through Claude, the engineer explores the industrial project and the connected machines and IoT (Internet of Things) devices in it.

**Step 3: Ask about the numbers.** IronFlock supports natural-language analysis of machine telemetry, production data and operational KPIs (key performance indicators), so the engineer asks in plain words how the machine has been performing.

**Step 4: Dig into the data.** Querying project databases, investigating anomalies and identifying operational issues are all listed capabilities. The tool list includes `execute_sql`, along with `get_dashboard_details`, `get_dashboard_image`, `describe_chart_types` and `ask_board_builder`.

**Step 5: Check devices and software.** The engineer next monitors device health, analyzes system logs and troubleshoots the applications involved. Among the listed tools are `get_appliance_health` and `get_appliance_logs`, and `docs_search` is there as well.

**Step 6: Act on the finding.** If an application needs changing, the connector lets the engineer deploy, update and manage applications across distributed edge devices.

**Step 7: Adjust the setup.** Other listed tools whose names concern follow-up work are `create_alarm`, `delete_alarm`, `delete_transform` and `estimate_project_cost`.